**`domain_already_exists` after updating a domain entry**

`domain_already_exists` can answer an update to a Bundle's domain entry in the Claude Tag API (beta, available to Claude Enterprise organizations only). The status is `409`, and it means another entry in the Bundle already has the `match` and `action` that you requested. The entry you tried to update still allows or blocks what it did before. If the matching entry, identified in `error.details.domain_id`, replaces it, delete the one that you tried to update.